**Q: I found SEP-2567 about sessionless MCP. Can I build my server straight from it, or is it just a draft?**

It isn't a draft, but it isn't the rulebook either. SEP-2567, "Sessionless MCP via Explicit State Handles," is a Standards Track proposal for the Model Context Protocol (MCP) with Final status. Peter Alexander both authored and sponsored it; it was created on 2026-03-11 and went through PR #2567. As a Final proposal, it is preserved as a historical record of the design as accepted, and protocol changes made after finalization do not appear in it. Read it to understand the design and its reasoning, then take the authoritative requirements for your server from the current MCP specification and its changelog.